**Q: API rate limits are too low for our data volume. Does Claude for Manufacturing's custom-connector skill give up on the API?**

It keeps the API and narrows its job. When rate limits cannot carry the volume, the skill tells Claude to move the bulk data path to Tier 7, the scheduled-export rung of its seven-tier access ladder, and to go on using the API for events. The skill states plainly that "the two tiers coexist," so one system can be reached through a scheduled export for bulk data and through its API for events.